# Worked example: plugin marketplaces for two teams

An organization runs Claude Desktop 3P through the Enterprise Admin Console and has three plugin marketplaces in its organization-wide list. The data team should get one extra marketplace. The support team should get only one of the three.

The administrator has already saved the **Connection** page, which must happen first. She opens **Organization settings > People > Permission policies**, clicks **Add permission policy**, and picks the data group. The group is synced from the identity provider, which is allowed, and like every group it can have one policy. She sets only what should differ.

**Data team.** She clicks **Edit** next to **Plugin marketplaces**. The new list is empty, and **Also include the organization’s marketplaces** is already selected. She adds the team's marketplace and keeps the checkbox on. The group now gets four marketplaces, and any marketplace later added organization-wide reaches it too.

**Support team.** In a second policy she clicks **Edit** again and clears the checkbox while the list is still empty. The console responds by copying the three organization-wide marketplaces into the policy. She deletes two. With the checkbox cleared, the group gets only what the policy lists.

**A later change.** The support team is now meant to have every organization-wide marketplace. She selects **Also include the organization’s marketplaces**, removes the remaining copy, and clicks **Save changes**. Removing it matters because a marketplace present in both lists reaches the group with the policy's settings. A copy is worth keeping only when the group needs different settings for that marketplace.